**`claude mcp add --web` on Team and Enterprise plans**

`claude mcp add --web` on a Team or Enterprise plan (Claude Code v2.1.332 or later, with a claude.ai login) checks the address you give against your organization's connectors and the connector directory. On these plans an Owner can add connectors, which are MCP servers on claude.ai, for the organization, and members connect them. When the organization has already added a connector at that address, sign in on the page that opens or connect it at claude.ai/customize/connectors. The command then ends once the connector is connected.